`claude plugin init`, the Claude Code shell command that scaffolds a plugin, writes nothing and exits `1` when it can't scaffold safely, and its message names the reason. Common reasons include an unknown `--with` value and an existing scaffold at the target when `--force` wasn't passed. Another is a managed marketplace allowlist without the `skills-dir` source, or a blocklist that names it. That case prints:

```
Plugins from ~/.claude/skills/ are blocked by your organization's managed settings
```